Every month Daniel, a technical writer, compiles an internal digest of Claude updates and sorts each item by what it touches, where it is used and which team should read it. One item is about a way to test plugins, and he isn't sure which headings it belongs under.

The claude.com changelog labels the entry for `claude plugin eval` in three fields. Its Feature is Plugins, its Surface is CLI (the command-line interface), and its Department is Engineering. The labels match what the command does: it is typed in a terminal, it runs a plugin's eval suite against Claude Code, and it returns scored, reproducible results as JSON and an HTML report. Daniel copies the changelog's three labels, Plugins, CLI and Engineering, into his digest and routes the `claude plugin eval` item to the developers.